Every few weeks, Priyanka emails a fresh bundle of Claude instructions and tools to the forty analysts at her logistics company, and every few weeks half of them are on an old copy. She administers the desktops and wants one place to publish from.

For Claude Desktop on third-party (3P), the administrator's channel for distributing plugins and skills is a plugin marketplace. A plugin is a package that can bundle skills, hooks, slash commands, sub-agents, and MCP servers. Priyanka can host the marketplace in git or serve it over HTTPS, and later maintain it by setting credentials, rolling out updates, or moving it to a new source.

A smaller office with neither a git server nor a file host has another route. Its administrator can deploy plugins from a directory on each device.